**I'm new to Android and was told to clear the Claude app's cache. I've looked around inside Claude and can't find the button. Where is it?**

You do this in your phone's device settings rather than in the Claude app. The steps for Claude for Android are:

1. Go to the app settings on your device.
2. Choose "Claude" in the list of apps.
3. Select "Storage & cache."
4. Tap "Clear cache."

Clearing the cache is a fix worth trying when Claude drafts a text or email but no sharing options appear for handing it to your messaging or email app. For that problem, also confirm that those apps are installed and set up on the phone.